**Q: First time planning a Claude API latency search, and I'm being asked for two dollar figures. Isn't one budget enough?**

They answer different questions. A measured latency search on a Claude API workload needs two separate money decisions.

The first is the budget for measuring, given in dollars and time. It can cover the whole plan, or a smaller plan that says what it leaves out.

The second is the cost limit per task. It matters because the plan puts paid levers on the table, and the limit decides how they are treated. A budget for measuring is not a cost limit per task, so approving the first leaves the second open. Settle both along with the plan, unless an earlier answer has already settled them.